In the `single-agent-loop` skill from Anthropic's single-agent-loop-kit repository, a rerun after an unclear result scores both the last kept variant and the new one, and the old side has to run on the old code. Claude checks out the commit that the last kept variant was scored on in a second working copy, made with this command:

```text
git worktree add
```

The eval runs in that copy, with its output pointed at the same results folder. Claude records the commit each rerun used and removes the second copy afterwards.